Every failed online lookup in a newsroom's fact-checking tool lands in the log as "search broke". The engineer on call cannot tell one cause from another and wants a dashboard that counts failures by kind.

The beta Claude Messages API (`POST /v1/messages`) supplies that category. When the web search tool fails, the `content` of the `web_search_tool_result` block is a `web_search_tool_result_error` object instead of an array of results. Its `error_code` takes one of six values: `invalid_tool_input`, `unavailable`, `max_uses_exceeded`, `too_many_requests`, `query_too_long` or `request_too_large`. Logging that field, together with the block's `tool_use_id`, gives the dashboard six buckets. The error object looks like this:

```json
{
  "type": "web_search_tool_result_error",
  "error_code": "query_too_long"
}
```